Connectors in a Claude Cowork plugin are the MCP integrations that the plugin depends on. Salesforce, Asana, Slack, and internal tools are the examples named in Anthropic's Claude Cowork product guide. Because they come bundled inside the plugin, which is a single installable package built around a specific job, the user doesn't have to hunt for them.